**Q: I'm seeing `settings_document_limit_exceeded` when updating our Claude Code managed settings configuration, though we only use a few settings documents. How do I make room?**

Unused documents count too. This HTTP 400 error from `POST /v1/organizations/claude_code/managed_settings/configuration` means that the organization has reached its limit of settings documents, including the ones nothing uses. You can free space in three ways:

- An owner can remove unused documents in claude.ai.
- Deleting a group's settings frees a document, if nothing else uses it.
- Clearing the default settings does the same, under that same condition.

None of these works once the organization has also reached its settings history limit, the cap on stored versions of its settings documents; that limit calls for contacting support. The Claude Code Managed Settings API is in beta and available to Claude Enterprise organizations only.